**Why EKS sessions may lose files after a week**

Seven idle days is the point after which a session's files get deleted on an Amazon EKS install of self-hosted Claude Managed Agents that uses the sample values file unchanged. Review that setting if sessions may sit longer between messages. The sample is one of several complete values files, one per kind of cluster, that the release archive provides under `kubernetes/chart/examples/`.